A researcher who recently joined a hotel-booking company suspects that someone studied the checkout flow before she arrived. She would like to compare her new findings with that earlier work, and she wants her own report stored where teammates will find it.

Both wishes are handled by `/research-synthesis` on one condition: a knowledge base connector must be connected. The skill belongs to the Design plugin in Anthropic's anthropics/knowledge-work-plugins repository, and it marks this kind of tool with the placeholder `~~knowledge base`. When the connector is available, the skill tells Claude to search for prior research studies and findings to compare against. It also tells Claude to publish the synthesis to the user's research repository.

She connects the company's knowledge base and passes her checkout interview notes to `/research-synthesis`. The plugin's CONNECTORS.md file is the place to check unfamiliar placeholders and which tools are connected.